**How to set up Elastic Cloud with the Elastic plugin for Claude**

The Elastic plugin, found in the Claude plugin marketplace on claude.com, is intended for building with the Elastic stack. It packages skills together with MCP servers and a telemetry mod. Two of its skills handle Elastic Cloud: `cloud-onboarding` deals with the organization, and `cloud-provisioning` deals with the infrastructure. The steps below draw on the descriptions in the plugin's listing.

**Onboard the organization with `cloud-onboarding`**

1. Configure the Cloud context and the API key for the `elastic` CLI, the command-line tool.
2. Establish a default region.
3. After that setup, invite users.
4. Assign Serverless project roles, which can be predefined roles or custom ones.

**Provision and operate infrastructure with `cloud-provisioning`**

1. Create a Serverless project. The listing names three kinds: Elasticsearch, Observability and Security.
2. Connect to the project.
3. Update or delete projects when that is needed.
4. Manage traffic filters, which include IP filters and AWS PrivateLink filters.

Serverless projects appear in both skills, in different ways. Assigning someone a role on Serverless projects belongs to `cloud-onboarding`. Creating, connecting to, updating or deleting the projects themselves belongs to `cloud-provisioning`, as does the management of traffic filters.